**When a Claude Code plugin reload needs forcing**

Plugin hooks can go on failing over a missing directory after a reload in Claude Code, because the reload may not have applied at all. The sign is an output line that finishes with `Run /reload-plugins --force to apply.` Two other results are possible. A plain `Reloaded:` without an errors line shows the hooks have stopped pointing at the vanished directory, while `N errors during load. Run /plugin for details.` sends you to the `/plugin` **Errors** tab. For the unapplied case, enter this at the Claude Code prompt:

```text
/reload-plugins --force
```